Yuki's product team spent weeks recording its brand at claude.ai/design. Now she asks Claude in an ordinary conversation for a deck in that brand, and Claude can't use it. In Settings > Design systems, the entry carries a tag reading Standalone.

The tag means the design system was built in standalone Claude Design and hasn't been migrated into Claude yet. Until it is, Claude can't use it in conversations. Yuki doesn't have to rebuild anything, because design systems from standalone Claude Design can be brought over. The migration starts from the Artifacts page, one person does it for the whole organization without needing to be an owner, and the originals don't change. Afterward, each design system's owner opens it, selects Finish the migration and sends the request to Claude. Design systems are in beta on Pro, Max, Ultra, Team and Enterprise plans, not Free.